**How can I show our organization's name in an internal tool?**

*We have a little dashboard that uses a Claude API key, and I'd love a header saying which org it's connected to. A long ID isn't very friendly. Can I get something readable?*

Use the `name` field. When you send `GET /v1/organizations/me` to the Claude API, the response is an `OrganizationInfo` object for the organization associated with your authenticated API key, and `name` is a string holding the name of that organization. It sits next to `id`, the UUID you wanted to avoid displaying, and `type`. In this sample response your header would read "Organization Name":

```json
{
  "id": "12345678-1234-5678-1234-567812345678",
  "name": "Organization Name",
  "type": "organization"
}
```